**Q: After pulling in a codegen update for the Anthropic C# SDK, will the test suite fail if `[Fact]` attributes came back on wrapped service tests?**

It won't fail, which is why you have to check for it yourself. In the anthropic-sdk-csharp repository, generated `*ServiceTest` methods that are wrapped by a `*MultiClientTest` (so that they run against every client flavour) are supposed to have their own `[Fact]` removed. Codegen puts `[Fact]` back on methods it regenerates. `GeneratedTestConformanceTest` notices this, but it only prints a warning and does not fail. The repository's CLAUDE.md guide therefore tells contributors to re-strip `[Fact]` from the wrapped services after each codegen update.